Unity Reference Map, a reference file in the partner-built Zoom plugin for Claude (a plugin for planning, building and debugging Zoom integrations, kept in the anthropics/knowledge-work-plugins repository), names four API areas to focus on when working with the Zoom Video SDK for Unity:

- Core SDK wrapper classes
- Session context/init params
- Audio/video helper wrappers
- Delegate/event interfaces for participant/media state